# The `anthropic_beta_vault_credential` Resource

The Anthropic Terraform provider, installed from the source address `anthropics/anthropic`, manages an Anthropic organization and Claude Managed Agents resources as code. It is beta pre-release software. One of its resources, `anthropic_beta_vault_credential`, represents a credential stored in a vault. The sensitive fields of such a credential are never returned in responses.

Two arguments must be present in every declaration. The first, `vault_id`, is a string that identifies the vault in which the credential is created. It cannot be updated in place: when its value changes, Terraform destroys the resource and creates it again. The second, `auth`, holds the authentication configuration for the credential.

Inside `auth`, the schema lists three nested configurations, and each of them is optional:

- `environment_variable`
- `mcp_oauth`
- `static_bearer`

Four further attributes are read-only, so a configuration can refer to them but does not set them. The `id` attribute is the unique ID of the credential and takes the form `vcrd_...`. Both `created_at` and `updated_at` are timestamps in RFC 3339 format. The fourth, `archived_at`, records when the credential was archived, and it is null for a credential that has not been archived.